**Identifying a channel that sits under another Slack workspace**

When a setting's origin is a channel under another workspace, the `anthropic_beta_claude_tag_slack_workspaces` data source describes that channel with a pair of Slack's own identifiers. One is a `channel_id` beginning with `C` or `G` (for example `C0456EFGH`), and the other is the `workspace_id` of the workspace containing the channel, beginning with `T` (for example `T0123ABCD`). In the public beta Anthropic Terraform provider, the pair is found in the `slack` attribute of the `slack_grid_channel` level, which for the `enabled` setting is `items.sources.enabled.slack_grid_channel.slack`.

```
items.sources.enabled.slack_grid_channel.slack
  channel_id     (String)
  workspace_id   (String)
```